**Q: Our users sit waiting while a Claude agent finishes its work, and runs drag on. Is there a prompt-level way to get quicker completions without swapping models?**

One option is to tell Claude that time matters and show it how much time has elapsed. In Anthropic's published runs, this made tasks finish sooner and cost less per task, with a small drop in score. It fits workloads like yours, where wall-clock time matters.

Because some score is given up, treat it as a tradeoff and not as a free win. The published results are directional, so run it against your eval and confirm that the quality loss is acceptable on your model and tasks. Deliver the elapsed time as a new message appended after the newest user message, never by rewriting `system`.